When a plant already has a CAD model and wants to see versions of it with different dimension values, the work consists of reading the model's parameters, applying sets of values, reading the resulting properties and keeping each variant as its own document. An existing model is required, because designing a part from nothing is outside this job entirely. In the Claude for Manufacturing plugin, the skill that does it is `design-space-explore`.